**Our MCP server verifies the signature on agent identity tokens from self-hosted Claude Managed Agents. That's enough validation, isn't it?**

A valid signature is only one of the conditions. The token is a short-lived JWT naming an agent, and your MCP server should accept a request only when all of these also hold:

- `iss` equals the issuer URL configured for the Managed Agents server.
- `aud` equals your receiver's audience.
- `exp` lies in the future.
- `iat` doesn't lie in the future.
- `typ`, found in the token's header, is `agent+jwt`.
- `token_use` is `agent`.

With issuer `https://agents.example.com` and audience `https://mcp-gateway.example.com`, for example, compare `iss` and `aud` against exactly those values. An access rule must also allow the token's `agent_id`.